**Does bucket ownership change where EFS requests go?**

*Here's our situation: we offer Claude with Enterprise Frontier Safeguards, and for most customers we hold the storage bucket, but one of them holds their own. I figured everything EFS-related goes through our one EFS workspace. Right?*

That's true only for the first group. On a platform that offers Enterprise Frontier Safeguards (EFS), who holds the bucket decides the workspace. When you hold a customer's bucket, route their requests through your workspace with EFS on. When the customer holds their own bucket, their requests belong in that customer's linked workspace. In both cases, include the customer's user profile ID in the `anthropic-user-profile-id` header on each Claude API request.